SciSpace for Claude searches research papers by topic or by research question. Its Claude marketplace listing calls the method "question-aware semantic search." Each relevant study comes back with six pieces of information: the title, the authors, the year, the citation count, the abstract and a link to the original paper. The results are shown in an interactive table in Claude.